Web access for a Claude Managed Agents agent should follow from the job: turn it on when the described work needs the web, and leave it off when the agent is general-purpose or its task is open-ended. The switch is per tool. For a job that does require the web, the Ruby SDK toolset entry below, passed in `tools:` to `client.beta.agents.create` (beta namespace), sets `enabled` to true on `web_fetch` and `web_search` in the `configs` of `agent_toolset_20260401`.

```ruby
{
  type: "agent_toolset_20260401",
  default_config: {permission_policy: {type: "auto"}},
  configs: [
    {name: "web_fetch", enabled: true},
    {name: "web_search", enabled: true}
  ]
}
```